A tool could run on half-written arguments if Claude's turn hits `max_tokens` mid-call, because the shortened input may satisfy the Zod schema. In a streaming loop over `client.beta.messages.toolRunner` (beta, TypeScript SDK), the guard is the turn's `stop_reason`. Only `tool_use` and `pause_turn` let a turn with a tool call proceed. For other values, exit the loop, for example with an application-defined error excluded from retries.

```typescript
class TruncatedToolInput extends Error {}

// after finalMessage()
if (
  message.content.some((b) => b.type === "tool_use") &&
  message.stop_reason !== "tool_use" &&
  message.stop_reason !== "pause_turn"
) throw new TruncatedToolInput("tool input cut off");

// in the catch block
if (err instanceof TruncatedToolInput) throw err;
```